# Inside a .docx file: the model used by the docx skill

Anthropic's GitHub repository anthropics/claude-agent-sdk-demos includes a demo called resume-generator, and that demo carries a set of instructions for Claude called the docx skill, stored at `resume-generator/.claude/skills/docx/SKILL.md`. The skill covers creating, editing and analyzing Word documents, with support for tracked changes, comments, formatting preservation and text extraction. Its license is marked proprietary, and the complete terms are in LICENSE.txt.

The skill starts from a description of the format: a .docx file is essentially a ZIP archive holding XML files and other resources, all of which can be read or edited. Some parts of a document are reached by opening that archive directly. The skill names five things that need raw XML access: comments, complex formatting, document structure, embedded media and metadata. To get at any of them, Claude is told to unpack the file and read the XML:

```bash
python ooxml/scripts/unpack.py <office_file> <output_directory>
```

Three locations in the unpacked folder are singled out as key structures. The main contents of the document are in `word/document.xml`. Comments are stored separately in `word/comments.xml` and are referenced from document.xml. Embedded images and other media files are kept in the `word/media/` directory.

Tracked changes, the recorded edits to a document, have their own tags. An insertion is wrapped in `<w:ins>` and a deletion in `<w:del>`. In the skill's examples, text is held in `<w:r>` elements called runs. Normal or inserted text goes in a `<w:t>` element inside the run, while deleted text goes in `<w:delText>`. Deleting the number 30 looks like this:

```xml
<w:del><w:r><w:delText>30</w:delText></w:r></w:del>
```